Paying for a Claude plan annually doesn't deliver a year of API credits at once. They arrive monthly, and each month's leftover expires. On plans that aren't annual, arrival comes shortly after each plan payment is processed, and expiry comes at the end of the billing cycle. In both cases nothing rolls over, which is the rule for the Claude API credits included with Max, Ultra, and Team plans.